You gave Claude Haiku 4.5 a thinking budget of 16,000 tokens and want to know what portion it consumed. The `budget_tokens` value in the request cannot answer that, since extended thinking (the deprecated fixed-budget mode of the Messages API) treats it as a target rather than a fixed spend. The actual figure comes back in the response's usage data, in the field `usage.output_tokens_details.thinking_tokens`.